While adding project activity to her team's reporting tool, a Go developer named Amara sees two near-identical completions in her editor. She copies code written for one into the other, and the types no longer match.

The Anthropic Go SDK has two separate project analytics methods, both in beta, and each has its own path, params type and item type.

`client.Beta.Organization.Analytics.Apps.Chat.Projects.List` takes `anthropic.BetaOrganizationAnalyticsAppChatProjectListParams`, calls GET /v1/organizations/analytics/apps/chat/projects, and returns pages of `anthropic.BetaAnalyticsProjectActivity`.

`client.Beta.Organization.Analytics.Projects.List` takes `anthropic.BetaOrganizationAnalyticsProjectListParams`, calls GET /v1/organizations/analytics/projects, and returns pages of `anthropic.BetaAnalyticsSessionProjectActivity`.

The item names are easy to swap. The shorter one, `BetaAnalyticsProjectActivity`, belongs to the method nested under `Apps.Chat`, and the one containing `Session` belongs to the method directly under `Analytics`. Both methods wrap their items in `*pagination.PageCursor[...]`.